**Q: My understanding is that a revenue entry from the journal-entry skill in Anthropic's finance plugin debits either deferred revenue or receivables. Have I got that right?**

You have. For the `revenue` type, the journal-entry skill (anthropics/knowledge-work-plugins) debits deferred revenue or accounts receivable, and credits revenue accounts by stream or category. To reach the amounts, the skill tells Claude to review contracts and performance obligations, calculate the revenue to recognize based on delivery or performance, and adjust deferred revenue balances. The skill describes this type as "Revenue recognition entries including deferred revenue adjustments". It does not provide financial advice, and it says qualified financial professionals should review all entries before posting.